Halfway through a refactor in Claude Code, a backend engineer on a Team plan sees that he has reached his seat's usage limit. His Owner enabled usage credits last week, and he wonders whether he must change a setting before continuing.

He has nothing to configure. After an Owner or Primary Owner of a Team or seat-based Enterprise organization has turned on usage credits, members simply work in Claude or Claude Code as usual. At the moment the seat's included limit is reached, the engineer chooses to continue, and from that point his usage is tracked as usage credit consumption and charged at standard API pricing rates, billed according to the plan type. Anthropic may change prices and plans at its discretion, and the current rates are listed on its pricing page.